**Briefing: how the Airtable plugin listing describes Airtable**

*Subject.* The Airtable plugin appears in the Claude plugin marketplace on claude.com. This briefing sets out what its listing claims about the Airtable product itself. Each claim below belongs to the listing.

*Role.* Airtable is presented as the layer that supplies agents with a database and with operations. The listing says that this holds whether the agents are running HR, ops, sales, marketing, product, or a custom business app.

*Data and views.* According to the listing, Airtable pairs structured data with what it calls "multiplayer visual surfaces." These are views that humans and agents share, so both work from the same surfaces. Five are named:

- grid
- kanban
- calendar
- gallery
- timeline

*Connections to other systems.* The listing also credits Airtable with sync integrations. Five services are named individually: Jira, Salesforce, Zendesk, Google Drive and Databricks. The list is left open, because it continues with the words "and the rest of your stack," which refers to the other tools that a user runs.

*Governance.* The listing ends its account of these features by saying that they are "all backed by enterprise governance."

*Summary of the counts.* The listing names six kinds of work, five shared visual surfaces and five specific sync targets.